### The user declined a custom tool call: what to send

Picture a Claude Managed Agents session that asks to run your `run_tests` tool, and the person reviewing the request turns it down. Your client must not execute the tool, and it has no result event to produce either. It reports the refusal and moves on to the next event. For an `agent.custom_tool_use` event with `evaluated_permission` of `"ask"`, the refusal is `{"type": "user.tool_confirmation", "tool_use_id": event.id, "result": "deny"}`, posted in Python through `client.beta.sessions.events.send`. A `user.custom_tool_result` belongs only to the approved path.